**Q: For CITE-seq with totalVI, am I right that the protein counts are kept apart from the RNA matrix rather than mixed into it?**

Yes. For CITE-seq data, which has both RNA and protein counts, the data preparation reference of the scvi-tools skill in Anthropic's Bio-Research plugin keeps RNA in `adata.X` and the protein data in a separate matrix. The protein counts go into `adata.obsm["protein_expression"]` as a numpy array, and the totalVI setup call is given that key:

```python
adata.obsm["protein_expression"] = protein_counts  # numpy array

scvi.model.TOTALVI.setup_anndata(
    adata,
    layer="counts",
    batch_key="batch",
    protein_expression_obsm_key="protein_expression"
)
```

The value of `protein_expression_obsm_key` is the same name under which the array was stored in `adata.obsm`.